**One call for the finished reply**

*Asked by someone scripting a CLI:* I don't care about the intermediate tool calls. With the Go tool runner, must I step through each turn, or can I just wait for Claude to finish?

*Answer:* Stepping is optional. The Anthropic Go SDK's tool runner (beta) has `RunToCompletion` for one-shot use. It runs until Claude produces a final response:

```go
message, err := runner.RunToCompletion(context.Background())
if err != nil {
    log.Fatal(err)
}
```

`runner` is the value returned by `client.Beta.Messages.NewToolRunner`. Check `err` before using the result. What you get in `message` is a `*BetaMessage`, whose content is a list of blocks. Should you later want the turns in between, `All()` iterates over each message and `NextMessage()` advances step by step.